**Q: So I keep running the same handful of test questions over and over while I tweak my prompt. Is the cookbook's text-to-SQL RAG code calling VoyageAI for a fresh embedding every single time?**

No. The Python `VectorDB` class in the Claude Cookbook guide "Text to SQL with Claude" (September 23, 2024), which retrieves schema details for Claude's prompt, keeps a `query_cache` dictionary that maps each query string to its embedding. The `search` method checks it first:

```python
if query not in self.query_cache:
    self.query_cache[query] = self.client.embed([query], model="voyage-2").embeddings[0]
    self.save_db()
```

A repeated query reuses the cached embedding and is not re-embedded through VoyageAI. A new query is embedded with `voyage-2`, added to the cache, and followed by a `save_db()` call, so the database is saved each time a new query is cached.